MCP roots help prevent accidental access to sensitive files that lie outside approved areas. In the Model Context Protocol, roots are the specific files and folders on a local machine that a server has been granted, and everything else is meant to stay out of reach. The protection is conditional. The MCP SDK does not enforce root restrictions, so the benefit appears only when the server implements its own checks on requested paths.